While reviewing a meal-planning app, a new teammate spots a dated string in the Python call that shortens long chats and asks whether it can be deleted:

```python
summary = client.beta.messages.create(
    model="claude-opus-5-6",
    max_tokens=16000,
    betas=["compact-2026-09-04"],
    messages=older,
    compaction={"type": "summarize"},
)
```

It has to stay. The string is a beta header. On Claude Platform, beta headers give access to experimental features and new model capabilities before they become part of the standard API.

This one, `compact-2026-09-04`, is required for keep-tail compaction, which the app uses with Claude Opus 5.6 on the Claude API. The call summarizes the earlier messages held in `older`, and the app then sends the returned block ahead of the recent turns it kept verbatim. That next request also passes the header through `betas`.